**Telling Claude clearly that its tool input did not parse**

A report about broken tool input should leave Claude in no doubt that the client received invalid JSON, and it should keep the raw text available for debugging. The Claude Messages API does not demand JSON in the `content` of a `tool_result`, so wrapping is a choice made for those two reasons. When fine-grained tool streaming yields a string that fails to parse, place it in a JSON object under one key, `INVALID_JSON`:

```json
{"INVALID_JSON": "<the unparseable input you received>"}
```